Zoom's official sample repositories for the Video SDK UI Toolkit sit under github.com/zoom, as listed by the Zoom plugin's ui-toolkit skill:

- `videosdk-zoom-ui-toolkit-react-sample`: React, with Hooks and TypeScript.
- `videosdk-zoom-ui-toolkit-vuejs-sample`: Vue.js, with the Composition API.
- `videosdk-zoom-ui-toolkit-angular-sample`: Angular, with Services and Guards.
- `videosdk-zoom-ui-toolkit-javascript-sample`: vanilla JS.
- `videosdk-auth-endpoint-sample`: an auth endpoint for Node.js JWT generation.